An empty result from `client.beta.files.list` right after a Claude Managed Agents session stops working doesn't necessarily mean the agent wrote nothing. Output files take roughly 1-3 seconds to be indexed, so TypeScript code using this beta call should repeat the request one or two times. The delay is measured from the `session.status_idle` event to the point where the files show up in the listing.